The `cold-start-interview` skill of the litigation-legal plugin (Anthropic's anthropics/claude-for-legal repository) has a dedicated path for solo practitioners. It covers caseload, contingency or retainer economics, client expectations and SOL (statute of limitations) tracking, and then moves to the case-theory and brief-style sections that apply to anyone who drafts. The skill tells Claude not to run the in-house path for solo users, even in compressed form, on the grounds that reserves, ASC 450 and board-memo framing are not the right frame for a solo practice.